Subtitle files at a film localization studio need small fixes all day, and the team wants Claude to make the edits in the files directly. Before launch, the finance lead asks whether that editing ability carries its own fee.

The feature is the Claude text editor tool, and it is priced like other tools used with Claude: you pay the standard input and output token rates of whichever model you call. The tool also needs a block of additional input tokens on top of the base tokens. For `text_editor_20250728`, that addition is 974 tokens on Claude 4.7 and later models and on Claude Mythos Preview, and 745 tokens on Claude 4.6 and earlier models. If the studio moves from Claude Sonnet 4.6 to Claude Opus 4.8, the tool's own overhead rises from 745 to 974 input tokens.